Players of a correspondence-style chess coaching app think for twenty or thirty minutes between moves. When they return to ask Claude about the position, the saved game discussion has expired and is processed from scratch.

The app uses automatic caching on the Claude Messages API, a top-level `cache_control` field that stores the prompt up to its last cacheable block. Its TTL, the lifetime of a cache entry, defaults to 5 minutes, which is shorter than these pauses. Adding a `ttl` value requests one hour:

```json
{ "cache_control": { "type": "ephemeral", "ttl": "1h" } }
```

The longer lifetime costs more to write: 2 times the base input token price, against 1.25 times for the 5-minute default. The top-level field works on every platform except Amazon Bedrock (`bedrock-runtime`), where it returns a 400 error.